`claude_tag_metrics` is an optional object in each List User Activity row (`GET /v1/organizations/analytics/users`, for Claude Enterprise organizations with a `read:analytics` API key). It reports Claude Tag activity in Slack by a user who has linked a Claude account. Deployments that do not offer Claude Tag reporting omit it from the response. Activity by Slack users with no linked account appears only in the `/summaries` Claude Tag counts, so these per-user rows do not add up to those counts.